**Q: Our playbook was written around one governing law, but a vendor's SaaS draft picks another. What does the commercial-legal plugin do with that?**

It flags the mismatch. The saas-msa-review skill in Anthropic's claude-for-legal repository applies the team's positions from `~/.claude/plugins/config/claude-for-legal/commercial-legal/CLAUDE.md`, and those positions assume the governing law recorded in that file. Two situations call for a flag: the agreement chooses a different governing law, or the deal spans jurisdictions with statutory overrides, meaning laws that can displace what the contract says. The skill's examples of the second case are EU-based users and California consumers. Its reason for the flag is that "the analysis may not transfer as written."